**Sentry organization auth token scopes**

Organization auth tokens in Sentry can be scoped to specific permission sets. The sentry-api skill in Anthropic's claude-tag-plugins repository lists eight common scopes: `org:read`, `project:read`, `project:write`, `event:read`, `event:write`, `member:read`, `alerts:read` and `alerts:write`. These are named as common ones, not as a complete list. The token is sent on every request to `${SENTRY_URL}/api/0/` as a bearer credential.

```
Authorization: Bearer ${SENTRY_TOKEN}
```